**Telling a sandbox which data belongs to its session**

*I'm new to this. Each of my agent's sessions works on a different CSV in S3, and some need a particular commit of our code. Where do I write that down so my self-hosted sandbox launcher can find it?*

Use the session's `metadata` field. In Claude Managed Agents (beta), that is where you pass file references for a self-hosted sandbox: an S3 path suits your CSV, and a commit SHA suits your code. The C# and Go SDKs spell the field `Metadata`.

A value for the CSV case looks like this:

```json
{"input_file": "s3://my-bucket/data.csv"}
```

The entry is only a pointer. Anthropic doesn't mount the file for you, so your spawn script retrieves the session, reads the reference, and stages the file into the working directory.